**Enumerating beta deployments from a Go program**

Seeing which deployments exist takes a GET request to the collection path /v1/deployments. A Go caller receives the answer as a cursor page, meaning a `*pagination.PageCursor` whose element type is `anthropic.BetaManagedAgentsDeployment`. Since the request targets the whole collection, no deployment ID is passed, only the context and the list params. In the Anthropic Go SDK the beta method for the job is `client.Beta.Deployments.List`.

```go
client.Beta.Deployments.List(ctx context.Context, params anthropic.BetaDeploymentListParams) (*pagination.PageCursor[anthropic.BetaManagedAgentsDeployment], error)
```